**Claude Code Base Action: `./test-local.sh` on Apple Silicon**

The `./test-local.sh` script is the integration test script of Claude Code Base Action, the GitHub Action that runs Claude Code in GitHub Actions workflows. It runs the workflow locally using Docker. When it is run on an Apple Silicon Mac, the script automatically adds this flag to avoid compatibility issues:

```bash
--container-architecture linux/amd64
```

A contributor on such a Mac does not have to supply the flag by hand when using the script.